`managed-agents-2026-04-01` is the beta header for Claude Managed Agents, the feature under which agents work in cloud or self-hosted sandboxes. The feature has beta status on each platform that supports it. Three platforms do: the Claude API, Claude Platform on AWS, and Claude Models on Google Cloud (Anthropic managed).